Quick entry, the feature of Claude Desktop on Mac that opens Claude from any app through a keyboard shortcut, works only while Claude Desktop is running. The app does not have to be in the foreground, though. It can sit in the background with no Claude window on screen, and double-tapping the Option key (the default quick access shortcut, once enabled) still brings up the text box for a new chat. Quick entry needs macOS 12 or later.